After finishing the header of her Claude Code skill for formatting lab reports, a chemistry graduate student named Ilse faces an empty page and does not know what the body should say. The example-skill template in Anthropic's claude-plugins-official repository gives five guidelines for the content of a skill's SKILL.md:

1. **Clear purpose**: state what the skill helps with.
2. **When to use**: define activation conditions.
3. **Structured guidance**: organize information logically.
4. **Actionable instructions**: provide concrete steps.
5. **Examples**: include practical examples when helpful.

Ilse can open with a sentence saying the skill helps format lab reports, list the requests it applies to, group her rules under headings for tables and figures, and write them as steps. The fifth guideline is conditional, so she adds a sample report excerpt only where it helps.